The rule for stacks in a measured latency search on a Claude API workload is strict: a stack of changes counts only once that exact configuration has been measured. A stack means several latency changes applied together. Its performance can't be inferred by adding up gains measured one by one, because changes interact. Nor can it be borrowed from a run on a different Claude model, where a measurement is only an estimate.